A team deciding whether to put Claude account login into a live product should plan for change. The behavior, the parameters and the endpoints of the sign-in flow can shift while it is prerelease software, so production use might not be a good fit. The Service Specific Terms apply, along with the team's agreement with Anthropic, for example the Commercial Terms of Service. These conditions hold because Sign in with Claude is a Beta Service.